**Q: I prototyped on the Claude API directly. Production will be Claude Platform on AWS or the Anthropic-managed Google Cloud offering. What should make me rethink cloud versus self-hosted?**

Three differences apply to Claude Managed Agents (beta) on both Claude Platform on AWS and Claude Models on Google Cloud (Anthropic managed).

First, the worker, the program that runs tool calls in a self-hosted sandbox, authenticates with the platform's credentials and has no environment key. Second, memory stores work only for sessions in a cloud environment, so an agent that needs them rules out self-hosting. Third, MCP tunnels for reaching private MCP servers are missing with either environment, since they exist only on the Claude API.

Google Cloud adds a fourth point: you write your own worker instead of running a prebuilt one.